# Glossary: Terms for Working with Agent Skills on the Claude API

**Agent Skill.** A folder that organizes instructions, scripts and resources so that Claude can do more. With the Claude API, a developer can call pre-built Skills and can also create, manage and call custom ones.

**Code execution tool.** The tool through which Skills reach the Messages API. Skills run inside its execution environment. Any request that uses a Skill lists this tool in `tools` and picks a model from the tool's API support section.

**Container parameter.** The Messages API parameter, `container`, in which a request names the Skills it uses.

**Skill source.** The origin of a Skill, which is either Anthropic or the developer's own upload. Origin and management are the only things that separate the two. Both kinds need code execution, take the same `container` structure and run in the same environment.

**Anthropic Skill.** A pre-built Skill that Anthropic maintains and that every user can access. Its `type` is `anthropic`, and its `skill_id` is a short name: `pptx`, `xlsx`, `docx` or `pdf`.

**Custom Skill.** A Skill that a developer has uploaded. Its `type` is `custom`.

**Skills API.** The API through which custom Skills are uploaded and managed.

**List Skills endpoint.** The endpoint that returns Skills of both origins. Its `source` parameter narrows the results, which is useful when an application wants to show only Anthropic's Skills or only the uploaded ones.